**Is deleting the one named thinking block enough?**

*Claude Opus 5.6 rejected my request as "bound to a different conversation" and pointed at a `messages.N.content.M` position. I planned to delete just that block and resend. Good?*

Not quite. That Claude API 400 means something earlier in the conversation changed after the block was produced, and the manual recovery removes the named thinking block together with all thinking blocks that follow it. Then retry once.

Inspect the history first, since two shapes call for a wider cleanup. If it contains `role: "system"` messages, or two consecutive messages with the same role, strip every thinking block, including those before the named one. Afterwards, fix whatever edited the system prompt, tools or earlier messages.